The `telemetry_destinations` endpoints of the Admin API manage OpenTelemetry destinations for a Claude Console organization. These requests, each under `/v1/organizations`, are sensitive actions meant for an `org:admin` access token:

```
POST   /telemetry_destinations
POST   /telemetry_destinations/{destination_id}
DELETE /telemetry_destinations/{destination_id}
POST   /telemetry_destinations/{destination_id}/workspaces/{workspace_id}
DELETE /telemetry_destinations/{destination_id}/workspaces/{workspace_id}
POST   /telemetry_destinations/{destination_id}/test
```

From top to bottom, they add, change and delete a destination, add and remove a workspace on a destination, and test a destination.